**Q: Am I remembering correctly that someone at Cognition predicted most agent sessions will soon be started by the agent itself?**

You are. In a claude.com article dated July 10, 2026, Silas Alberti, SVP of Research at Cognition, predicted that in a year or two 90% of agent sessions will be proactive ones. He described a proactive session as one in which the agent finds a problem, scans the codebase and messages the engineer with the fix. Alberti expected such proactive agents to become the default for engineering teams. The 90% figure is his forecast and not a measurement. Cognition is the company that builds Devin, an autonomous AI software engineer.